**Q: Terms accepted for EFS, Claude Platform. What comes next?**

First confirm that you have access. Open the **Programs** page in the Claude Console, at platform.claude.com/settings/programs, and look for **Configure**. When it appears, access is in place.

The next step splits by what your company uses:

- With Enterprise Frontier Safeguards (EFS), which is in beta, go on to add cloud resources, following the EFS setup guide.
- With only Enterprise Data Controls, you don't need a storage bucket of your own.

If **Configure** isn't shown, the setup guide's part on accepting the terms ends with the cases to check. Note that this signal is in the Console, although you accepted the terms in the Verification Portal.